`hookSpecificOutput.additionalContext` injects text into Claude's context from a Claude Code `UserPromptSubmit` hook, which fires when a prompt is submitted and before Claude processes it. This output adds the branch state to every prompt:

```json
{
  "hookSpecificOutput": {
    "hookEventName": "UserPromptSubmit",
    "additionalContext": "Current branch: release-42. Deploy freeze until Friday."
  }
}
```

The nesting matters. If `additionalContext` is placed at the top level of the JSON, Claude Code silently ignores it.